# Memo: what CloudTrail logging for Claude Platform on AWS covers and costs

**To:** finance partner and platform lead
**Subject:** a logging line item for our Claude workloads

We want records that show usage patterns and help us investigate problems. Anthropic recommends that Claude Platform on AWS customers log activity on a rolling basis of 30 days or more, and we propose to meet that with AWS CloudTrail.

**Recorded with no extra configuration.** CloudTrail logs Management events by default. On this platform they are operations on workspaces, external keys, telemetry destinations, compliance, vaults, webhooks and rate limit increase requests.

**Recorded only if we opt in.** The remaining operations are Data events:

- inference
- batches, files and skills
- models and user profiles
- usage and cost reports
- Claude Managed Agents operations, apart from vaults and webhooks

Data events appear only after we configure data event logging explicitly, and that configuration brings additional CloudTrail charges. Our model calls are inference operations, so seeing them in CloudTrail depends on approving this spend.

**A gap that spending doesn't close.** CloudTrail's view is limited to traffic through the AWS gateway, all of which it can capture. Some Claude Console requests reach Anthropic directly, including those from pages marked No under "Through AWS gateway", and CloudTrail can't record them.

**Ownership and access.** The CloudTrail setup lives in our own AWS account. Turning on logging gives neither AWS nor Anthropic access to our content beyond what billing and service operation need.

**Request.** Approve data event logging so that inference traffic is part of the 30-day record.